**Q: "Implicit disabling combination" in a Claude Security audit: what counts as one?**

That is the first of two finding classes in the Configuration Interaction Audit, stage 3 of the attack-surface-analysis skill in the Claude Security plugin for Claude Code. It is an assignment of values to two or more options under which a security-relevant feature fails in one of three ways:

- The feature does not run.
- The feature runs vacuously, meaning the check executes but is made trivially true.
- The feature is bypassed by an alternate path.

None of the options involved may be a self-describing disable switch for the affected feature, that is, an option whose documented intent is to turn that feature off.